Curiosity about Claude Opus 4.7's spatial reasoning capabilities led a full stack developer, Rene Hangstrup Møller, to make a puppet show that runs in the browser from webcam video and voice. In it, one puppet copies the user's movements in real time while an AI-driven companion puppet banters with them, and speaking a prompt can change the scenery or produce a 3D prop. The Most Creative Use of Opus 4.7 prize in the Built with Opus 4.7 Claude Code hackathon went to this app, which is called Virtual Puppet Theater.